**The PR Steward setting in Settings > Code**

The **PR Steward** section of **Settings > Code** on claude.ai (https://claude.ai/settings/claude-code#pr-steward) controls how much PR Steward does across all the GitHub pull requests that you open. PR Steward is the Claude Code agent that addresses review feedback and attempts to fix failing checks and merge conflicts. The setting has four options: **Off**, **Only when tagged**, **Act on its own**, and **Customize**. You need a connected GitHub account to change it.